**Approval path for spec changes from the MCP Filesystems Working Group**

The Model Context Protocol (MCP) Filesystems Working Group distinguishes two kinds of specification change. An additive spec change needs consensus in the Working Group (WG) first and Core Maintainer approval after that. A breaking or fundamental spec change also starts with WG consensus, and then needs both Core Maintainer approval and wider review. Consensus inside the group is therefore not enough by itself to change the MCP specification in either case.